**I run a bunch of campaigns at once and honestly lose track of which ads are carrying them. I heard the Motion plugin for Claude only picks out the winners. Is that right?**

That is only part of what it is described as doing. According to its Claude marketplace listing, the Motion Creative Analytics plugin analyzes creative performance across campaigns, using the Meta ad data it connects to Claude. Surfacing top performers is one of three things the listing names. The second is spotting declining creatives, meaning ads whose performance is falling. The third is helping you "understand what's working and why." For someone with several campaigns running, the listing therefore describes a view of both the strong ads and the fading ones.